Preserved thinking, which Claude Fable 5.2 uses, makes earlier thinking blocks depend on the history that precedes them. If a harness (the application code that assembles each request) modifies the system prompt, the tools, or an earlier message between requests, the thinking blocks located after the modified point become invalid. Anthropic's recommendation is to keep the history append-only, with compaction and context editing as the exceptions. Under that approach no thinking gets dropped and the cache hit rate stays high.